The Anthropic Trust Center (https://trust.anthropic.com/resources) hosts the full HIPAA Implementation Guide, which covers Claude Enterprise and configuration requirements. Questions about zero data retention (ZDR) go elsewhere. For the most up-to-date information on which Claude products and features are ZDR-eligible, refer to the terms of your contract or get in touch with your Anthropic account representative.